**Three attempts before a Python call gives up**

Suppose a script calls `client.messages.create()` and the Claude API answers with 429 Too Many Requests. Under default settings, the client tries again, and it can try a second time after that, which makes three attempts altogether. A 408 Request Timeout, a 409 Conflict, any 5xx server error, a failed connection and a timed-out request get the same treatment. This behavior is the automatic retry feature of the Anthropic Python SDK, whose default is two retries.